**A second viewer joined late and sees only part of the session**

*Our Go dashboard attaches to a Claude Managed Agents session that has already been working for a few minutes. It shows new activity, but none of the earlier agent messages. Is our SSE handling broken?*

Your code is probably fine. The server-sent events (SSE) stream of a Managed Agents session starts from the moment you open it. It delivers events that occur from then on, and whatever happened earlier never arrives on that stream. In the Anthropic Go SDK, the cutoff is this call in the beta namespace:

```go
stream := client.Beta.Sessions.Events.StreamEvents(ctx, session.ID, anthropic.BetaSessionEventStreamParams{})
defer stream.Close()
```

To watch a piece of work live from its beginning, have the stream open before the user message that triggers it is sent.